**Getting a summary from Claude that a program can read**

A program that must pull the parties or the rent out of a summary needs predictable boundaries between topics. One way to get them is to request bullet points inside an XML header per topic and to show Claude a tiny template of the format:

```text
<parties involved>
- Sublessor: [Name]
// Add more details as needed
</parties involved>
```

The template holds an opening tag, one placeholder bullet, a comment inviting further details, and a closing tag. This instruction-plus-example pattern appears in the sublease prompt of the Claude Cookbook summarization guide, inside the Python function `guided_sublease_summary` (default model `claude-sonnet-5-5`).